Spend limit increase requests have a short life cycle in Claude Enterprise. One comes into being when a member clicks **Request more usage** in claude.ai; the Spend Limits API has no way to create one. The request then waits for an admin with its `status` set to `pending`. It finishes as either `approved` or `denied`, and both of those statuses are terminal. Through the API, admins list the requests, read them, and approve or deny them.